# Briefing: Principles Behind the Parameter Fixation Strategy Skill

**Subject.** The Parameter Fixation Strategy skill, found in Anthropic's bio-research plugin, advises scientists on which project parameters to fix (keep) and which to float (leave open to change).

**What to fix.** The skill's One Parameter Rule says to fix one meaningful constraint and let the rest float. It holds that constraints engender creativity because limitations focus resourcefulness. The parameter to fix is the one where the scientist has an advantage, and tools should not be forced into the wrong problems, a principle it calls technique-application match.

**Why leave the rest open.** Floating parameters supply pivot options, so the skill equates flexibility with resilience. A fixed choice is also reversible: a scientist who gets stuck can unfix a parameter in the middle of a project.

**Illustration.** A *Drosophila* neurobiologist serves as the skill's well-constrained case. The *Drosophila* nervous system stays fixed, and specific questions and methods float. Deep expertise in the system and the many tools available make this work, and the scientist can take up the most impactful questions as the field evolves.

**Historical lesson.** Citing Illumina, the skill says the best technologies emerged from working within constraints. The strategy page of its Parameter Strategy Document puts that idea to use by asking for a historical parallel, such as Illumina, described by the constraint, the innovation made within it, and its application to the scientist's project.

**Questions on record.** That strategy page also captures answers to four strategic questions, covering a quick prototype (how to test quickly), team strengths (who is good at what), the scientist's passion (what energizes them) and competitive advantage (their edge).